Respond, wait for closure, then move: that sequence protects the response files your team writes to its own bucket. Anthropic might not read a response file if the workspace's customer-owned bucket has already been replaced or removed. The risk applies to both kinds of change in the Enterprise Frontier Safeguards (EFS) beta, whether you switch to another bucket or stop using one. So before touching a workspace's storage settings, answer its open Safety Cases and let them close.